**Summarizing a Claude Tag Bundle's repository edit from the feed**

Repositories that gained or lost write access on a Claude Tag Bundle are best identified by GitHub ID, from `repo_ids_added` and `repo_ids_removed`, since the names in `repos_added` and `repos_removed` may be out of date. Those that became or stopped being read-only are given by ID in `read_only_repo_ids_added` and `read_only_repo_ids_removed`. If `repos_truncated` or `read_only_repo_ids_truncated` is `true`, the matching list was cut. All these fields sit in per-GitHub-organization items of `github_access_changes`, on the Activity Feed event `ccr_agent_proxy_profile_updated`. Claude Tag's API is in beta (Claude Enterprise only).